**Don't recreate the containers right after copying a backup in**

Even a current backup can contain an expired server certificate. For that reason, when the whole `data/` directory of a Claude Enterprise MCP tunnel on Docker Compose has been lost and brought back, creating the containers is not the immediate next move. Put the directory back with matching owner and mode, refresh the server certificate, and only afterward create both containers again. Research preview tunnels need release 3.0.0 or later to use these steps, titled "Restore a backup."